**The context feature with no beta header**

Of the three Claude API features for managing a long-running agent's context (compaction, tool-result clearing and memory), only one works without a beta header, and only one is set off by the model itself. It runs when the model issues a tool call, not when the conversation crosses a token threshold. That standalone feature is the memory tool, used for persisting notes across sessions and identified as `memory_20250818`.